Outbound traffic at Omar's agency goes through a proxy that decrypts and inspects connections, and workstations learn the routing from an automatic configuration script. Omar needs to know how Claude Desktop on Claude for Government will behave there.

The desktop application follows the operating system's proxy settings, including PAC URLs, which point to such scripts. TLS inspection at the proxy should work, but Omar should validate it in his own environment before rollout.

He should not assume that the proxy sees everything, because some traffic bypasses it. Cowork, the mode for longer tasks, runs shell commands in a sandbox virtual machine. Where no proxy settings reach that sandbox, as on Linux, its commands connect directly. Outbound access from those commands is still governed by the **Allowed network hosts** setting on the Config page.